**Connect a gateway (Claude Tag)**

**Connect a gateway** is the button that starts registering a Claude Tag gateway, a service your organization runs between Claude and its internal systems. It sits in the **Gateways** section of the **Federated agent access** page, under **Claude Tag** in admin settings. Only an organization Owner, or an admin with full Claude Tag management permission, can connect a gateway. In the dialog's **Gateway address** field, enter just the host, in lowercase, beginning with `https://`, such as `https://gateway.example.com`. Whatever address you enter becomes the audience of the identity token Claude sends.